**Q: I keep seeing Claude Duet called a "proactive agent" and I honestly don't know what that means day to day. What would Claude actually be doing for me in there?**

Anthropic's October 21, 2026 changelog entry for the Claude Duet research preview describes four behaviors. Claude brings you what needs your attention. It does the tasks that you hand to it. It keeps going after you step away, so the work continues without you present. It can also take action in the apps you've connected. In Anthropic's wording: "Claude brings you what needs your attention, does the tasks you hand it, keeps going after you step away, and can take action in the apps you've connected."